The connect form is open on Ingrid's screen, and she can't tell which action actually stores the Amplitude login for her publishing company. She chose **Sign in to Amplitude as Claude** in Claude Tag so that Claude can create charts for the editors.

The sign-in itself does the saving. Ingrid clicks **Sign in with Amplitude** at the bottom of the form, and a sign-in window opens. There she signs in as the dedicated Amplitude user created for this connector, not as herself, and approves access. Once the sign-in completes and the window closes, the connector is saved. Amplitude's connector page then opens, with the new credential marked **New**.

If this is the first Amplitude credential added from the **Claude's connectors** tab, it is on in every workspace and channel from that moment.